**Climbing the price ladder: Haiku, Sonnet, Opus and Fable in the Message Batches API**

Sorting Claude models by batch price makes several groupings easy to remember. The Message Batches API, which processes Messages requests asynchronously, quotes one rate for input and one for output, each in dollars per MTok (million tokens).

The lowest rung belongs to Claude Haiku 5.5 with prompts of up to 100,000 tokens, at $0.05 input and $0.25 output. A Haiku 5.5 prompt over 100,000 tokens moves to a second tier that is five times higher, $0.25 input and $1.25 output. Claude Haiku 4.5 sits above both of those tiers at $0.50 and $2.50.

Three Sonnet models come next. Claude Sonnet 5, Sonnet 5.5 and Sonnet 5.6 each cost $1 input and $5 output. The Sonnet 4 generation is listed higher, at $1.50 and $7.50. That rate covers Claude Sonnet 4.6, Claude Sonnet 4.5 (retired, except on Amazon Bedrock (bedrock-runtime)) and Claude Sonnet 4 (retired, except on Claude Models on Google Cloud (Google managed)).

Claude Opus 5.5 and Opus 5.6 follow at $2 input and $10 output, double the batch rate of Sonnet 5.6.

The Fable models stand higher again. Claude Fable 5.2 costs $4 input and $20 output, which makes it the least expensive Fable version in a batch. Claude Fable 5.1 and Claude Fable 5 both cost $5 and $25.

On every rung named here, an output token costs five times as much as an input token, so the order of these models is the same whether a job is heavy on input or on output.